A podcast editor wants a small tool that turns episode transcripts into show notes. She subscribes to Claude Ultra, and she has put off the project because she assumes that calling Claude from her own code means entering a card on a second account first.

Her subscription already funds a start. Claude Max, Ultra, and Team plans, including discounted Team plans, come with monthly credits for the Claude API, meant for building and running your own applications and agents. Claude Platform asks for no payment method to use them.

The credits have to be claimed. She links a Claude Console organization (the Console is at platform.claude.com) to her Ultra plan. From then on, credits land in that organization each billing cycle, or monthly on annual plans, and her show-notes tool makes its requests in that organization. The credits aren't available on any cloud platform.